A launch script for Claude Managed Agents self-hosted containers can find `ANTHROPIC_WORK_SECRET` unset even though the work item has a per-session secret. The fix is to read the item's JSON from standard input, pull out the `secret` field with `jq -r '.secret // empty'`, and pass the result into the container as `ANTHROPIC_WORK_SECRET`. This manual step is needed whenever the script is spawned by the `ant` CLI command `ant beta:worker poll --on-work`, which leaves that variable for the script to set.